Twice in one afternoon, a delete call fails for a developer at an event-ticketing company who is removing a former venue partner's record. The first attempt came while the venue's workspaces were still active, and the second came twenty minutes after they were archived.

Both refusals are expected when deleting an Enterprise Frontier Safeguards (EFS) customer's user profile on Claude Platform. The API refuses the delete until every workspace linked to that user profile is archived, which accounts for the first failure. Archiving also detaches a workspace's bucket, and if a bucket was attached, the API keeps refusing for 3 hours. The venue had one attached, which accounts for the second.

The developer should confirm that no linked workspace remains unarchived, let the 3 hours pass, and send the delete request again. Archiving can't be undone, so needed files are downloaded beforehand.